Sofia built a dashboard that tracks the health of her company's Claude Code plugins. Her script picks problems out of the validator's printed text with regular expressions, which is fragile to maintain.

`claude plugin validate` can produce machine-readable output directly. The `--json` flag outputs the validation report as one JSON object, which her script can parse as a whole:

```bash
claude plugin validate ./my-plugin --json
```

The exit codes are the same as without the flag: `0` for a pass, `1` for a failure, and `2` for an unexpected error in the validator. Any pass-or-fail logic that she already has keeps working.

The flag requires Claude Code v2.1.259 or later, so Sofia confirms that the machine running the script has at least that version.